**Install extension** is one of three choices in Claude Code's "Claude wants to use your browser" prompt. Selecting it opens the Claude in Chrome install page in your browser and starts a guided setup. Once you've added the extension and it connects, select "Continue with browser tools", and Claude resumes the task in your browser. To set up browser tools later instead, add the extension and run this in your shell:

```bash
claude --chrome
```